A conference organiser's worker process hands talk proposals to a Claude Managed Agents (beta) agent, which may start dynamic workflow runs to sort them. The worker needs to know when to exit.

Open the event stream first, then send the `user.message`. Track each run from `workflow_run.created` to `workflow_run.status_ended`; a `workflow_run.error` doesn't end a run. Stop at an `end_turn` idle with no run open, or on termination. In the Python SDK, with `task` as the request text:

```python
open_runs: set[str] = set()
with client.beta.sessions.events.stream(session.id) as stream:
    client.beta.sessions.events.send(
        session.id,
        events=[{"type": "user.message", "content": [{"type": "text", "text": task}]}],
    )
    for event in stream:
        match event.type:
            case "workflow_run.created":
                open_runs.add(event.workflow_run_id)
            case "workflow_run.status_ended":
                open_runs.discard(event.workflow_run_id)
            case "session.status_idle":
                if not open_runs and event.stop_reason.type == "end_turn":
                    break
            case "session.status_terminated":
                break
```

This loop keeps waiting at every other idle, so the worker needs its own handling for `budget_reached` and `retries_exhausted`.